While learning the firm's review process, a junior associate notices that a trust is only half funded and that one account has no named beneficiary. Neither problem sends money to the wrong person, and she wants to know how seriously to rank them.

The estate-and-tax-brief skill in Anthropic's Claude for Financial Advisors plugin has two tiers below High for cases like these. Medium covers titling mismatches, meaning accounts registered differently from what the plan calls for, that don't misdirect an asset outright but keep the estate plan from functioning as intended. Partial trust funding and a wrong account type are the skill's examples. Low covers missing beneficiary designations where a plan default or contingent structure still applies, along with minor documentation gaps. Her half-funded trust matches the Medium example, and the missing beneficiary is Low only if such a default or contingent structure still applies.